Suppose an application has four scanned pages of one report and needs an answer that draws on all four. Separate calls for each page are unnecessary, because Claude vision accepts multiple images in one Claude API request and considers them together. The same joint analysis, available on vision models including Claude Sonnet 5.6 (`claude-sonnet-5-6`), also handles side-by-side comparisons and questions about what changed between two pictures. Each page or picture is supplied as its own `image` content block in the request.